Moving or renaming result files to imitate the standard hillclimb folder is not the route for eval data that lives in a different structure. In the Claude API skill's tooling, the developer supplies a small reader of their own, has it build a dict that conforms to the v2 hillclimb state schema, and invokes the renderer directly, copying the single line shown in `build-report.mjs`:

```
render.render(state)
```

The built-in adapter remains the choice when the run already follows `.claude/hillclimb/<flow>/`.